PDF support in the Claude API processes PDF documents so that Claude can analyze both their text and their visual content. The feature launched on November 1, 2024 for use with the new Claude Sonnet 3.5, the upgraded version of that model. On November 13, 2024, Anthropic extended PDF support to all Claude Sonnet 3.5 models.